`scripts/depmap_python.py`, `scripts/depmap_ts.mjs` and `scripts/depmap_c.py` are starter scripts shipped with the Claude Code Migration Kit. Each one implements the contract laid out in the kit's dependency-map prompt, `prompts/01-dependency-map.md`, which asks for a deterministic script that builds the map ordering a migration's work. The kit's advice is to adapt one of these three rather than write a new script from scratch.